An administrator hands Oskar a file called `service-account.json` and says his nightly Python job should call Claude under that identity alone, whichever account happens to be logged in on the machine.

Explicit credentials handle this. `AnthropicGoogleCloud` in the Anthropic Python SDK accepts a `google.auth` Credentials object through `credentials`, refreshes it as needed, and uses it ahead of Application Default Credentials. Oskar builds the object from the keyfile with the cloud-platform scope:

```python
from google.oauth2 import service_account
from anthropic import AnthropicGoogleCloud

credentials = service_account.Credentials.from_service_account_file(
    "service-account.json",
    scopes=["https://www.googleapis.com/auth/cloud-platform"],
)

client = AnthropicGoogleCloud(
    location="us-central1",
    workspace_id="wrkspc_...",
    credentials=credentials,
)
```

He leaves `project` out, since the client takes it from the service account when it is omitted. A `token_provider`, if one were also passed, would take precedence over these credentials.